A logistics company has decided that all staff will use Claude Desktop with Claude Enterprise only, leaving Amazon Bedrock behind. Grace, who owns the device policy, wants to know what to delete.

Moving everyone to Claude Enterprise means removing the keys that connect Claude to the cloud provider from the policy or profile, such as keys that start with `inference` or `bootstrap`. Three more keys go as well:

- `disableDeploymentModeChooser`
- `deploymentMode`
- `deploymentOrganizationUuid`

Grace's fleet receives some settings from a bootstrap server, which adds a step. Any keys she wants to keep from that server must be copied into the policy or profile itself. If `allowedWorkspaceFolders` is one of them, she checks the list first, because it limits which folders migrate. She also sets `importThirdPartyHistoryIntoOrgUUID` to her organization ID, which either migration option requires.